`routing_key` and `event_action` are two top-level fields in the body of a PagerDuty Events API v2 `/v2/enqueue` request. The first is the integration key, 32 hexadecimal characters long. The second takes one of three values: `trigger`, `acknowledge` or `resolve`. The `pagerduty-api` skill in Anthropic's claude-tag-plugins repository shows them as follows, with `|` separating the alternatives:

```json
"routing_key": "<32-hex-char integration key>",
"event_action": "trigger" | "acknowledge" | "resolve"
```